**I made a typo in `config/`, and I think the proxy of our Claude Enterprise MCP tunnel didn't come up on Docker Compose. How can I be sure, and how do I recover?**

Read the proxy log that the recreate command prints. The check passes when it contains `mcp-proxy listening`. Without that line, take the host out of service so that it receives no requests while you work:

```bash
docker compose stop tunnel-client
```

Correct the error, then repeat the whole recreate command from the install's deployment directory, not just part of it:

```bash
docker compose stop tunnel-client &&
  docker compose up -d --force-recreate mcp-proxy tunnel-client &&
  sleep 5 && docker compose logs mcp-proxy
```

Once `mcp-proxy listening` appears, move on to checking the tunnel client's log.